**The process that does the work behind an Agent Proxy**

One Claude Code process does the actual work in a self-hosted Agent Proxy setup, running as the runner's user on a pod, VM, or container called the runner. Credentials for your services are added to its requests by the proxy, while its queue and its transcript of what Claude reads and writes are held by Anthropic. That process is the session.